Download a chart image, a video clip or an audio file that Claude made with the code execution tool, and more than the media arrives with it. On the Claude API, such files carry a signed credential that can be verified, provided the format is a supported one. The same holds when a skill created the file. These credentials are C2PA Content Credentials.